`tunnel.tokenVersion` is a key in the `values.yaml` of Anthropic's MCP tunnel Helm chart that controls rotation of the tunnel token in installs with programmatic access. Incrementing it rotates the token on the next upgrade of the release. The value is a quoted string, as shown here. MCP tunnels on Claude Platform are in research preview.

```yaml
tunnel:
  tokenVersion: "1"
```